**A summary of the wrong thread**

An in-house lawyer asks for a summary of a supplier negotiation, then clicks over to a message about an office lease while he waits. The summary that comes back describes the lease.

He had pinned the pane in Claude for Outlook, the add-in that runs Claude inside Outlook, by selecting the pin icon at the top of the pane. Pinning keeps the pane open as he moves between emails, but it does not tie Claude to the message where he started. Even with a pinned pane, Claude may act on the email he switches to while it works.

For a request about one email, he has two options. He can stay on that email until Claude finishes, or he can move on and then check that the result is about the email he meant.